Having just created an application called "Claude" in PingOne, an IT contractor named Bashir needs the two systems to recognise each other, so that his client's staff can sign in to their Claude Team plan with their PingOne accounts.

This is the SAML configuration step, and information travels in both directions. In PingOne, Bashir chooses "Manually Enter" and supplies the SP (service provider) details, which are the ACS URL and the Entity ID. Both come from the WorkOS setup flow in Claude's Identity and access settings, found at claude.ai/admin-settings/identity for Team and Enterprise plans or platform.claude.com/settings/identity for Console organizations. Going the other way, he downloads the IdP (identity provider) metadata from PingOne and uploads that file in the WorkOS setup flow when it prompts him.